**Keeping web, mobile, and scheduled tasks off members' computers**

A computer linked through the Claude desktop app gives Claude a route to a member's local folders and applications. Enterprise admins running the new unified Claude experience, which combines chat and Cowork, can close that route for three kinds of task: web, mobile, and scheduled. They do it by switching off the organization setting called Computer access.